Managed Agents on Claude Platform bundles web search into its agent toolset. Once that toolset is added, search is on by default, with no separate step to enable it. Configuration lives on the toolset's `web_search` entry, which accepts domain lists and `user_location`. Three settings are not available for web search in Managed Agents: `max_uses`, `citations` and `cache_control`. By contrast, a Messages API request sets `max_uses` directly on its `web_search` tool.